**Run and read permissions in a corporate launcher's macOS sandbox**

A launcher sandbox for Claude Desktop on 3P Code sessions builds on Apple's `bsd.sb` profile and `process-fork`. Beyond those, it must at minimum let these programs be run and read, each by its resolved path:

- the Claude Code engine that Claude Desktop passes to the launcher, under `~/Library/Application Support/Claude-3p/claude-code/`
- `/bin/sh`
- `/bin/bash`, which `/bin/sh` runs
- `/usr/bin/plutil`
- the user's login shell
- the organization's `apiKeyHelper` command
- programs that users' commands need, such as `git`

The launcher is the organization's own program that starts Claude Code.